`make_confirm()` is an example approval factory for the beta browser toolset in Anthropic's Python SDK. Its callable approves any member except `javascript_exec` and `file_upload`. Approvals are remembered by member name, page URL and escaped input, so each covers only that exact input on that page. With no URL or a non-`http`/`https` scheme there is no web origin, so it asks every time through your `ask_user()`.

```python
import json
from collections.abc import Callable
from urllib.parse import urlsplit

from anthropic.tools.browser import BetaConfirmContext

GATED = {"javascript_exec", "file_upload"}

def shown(value: object) -> str:
    return json.dumps(value, ensure_ascii=True, indent=2)

def make_confirm() -> Callable[[BetaConfirmContext], bool]:
    granted: set[tuple[str, str, str]] = set()

    def confirm(context: BetaConfirmContext) -> bool:
        name = context.member
        if name not in GATED:
            return True
        detail = shown(context.input.to_dict())
        page = context.tab_url
        where = shown(page) if page else "a tab with no URL"
        question = f"Allow {name} on {where}?\n{detail}"
        if page is None or urlsplit(page).scheme not in ("http", "https"):
            return ask_user(question)
        key = (name, page, detail)
        if key not in granted and ask_user(question):
            granted.add(key)
        return key in granted

    return confirm
```